A customer who sends only a 3D model, in STEP or another format, with no drawing puts that line on a path where the design step of the claude-for-manufacturing plugin imports and reads the file but generates nothing; the contract warns that importing STEP is unverified. More commonly a drawing is supplied, whether PDF, image or text extract, and the part is built from it. In the intake form's `geometry_path` field, the 3D-only situation is `C1` and the ordinary drawing situation is `C2`.